**Q: Can I force a retry on a dropped MCP server from my Agent SDK code?**

Yes. The Claude Agent SDK has a manual retry for an MCP (Model Context Protocol) server connection in both languages: call `reconnectMcpServer()` in TypeScript, or `ClaudeSDKClient.reconnect_mcp_server()` in Python.

The call isn't always needed. Claude Code reconnects remote servers itself and shows `"pending"` while it does so. After five failed attempts the server reports `"failed"`, or `"needs-auth"` if it needs authorizing again, and a `"failed"` HTTP or SSE server keeps being retried in the background after a transient error. Check the outcome with `mcpServerStatus()` in TypeScript or `ClaudeSDKClient.get_mcp_status()` in Python.